**Identifier versus display name for a generated file**

A file that the assistant produces through tool use has both an identifier and a name for display, and the Claude Compliance API reports them separately. After calling `GET /v1/compliance/apps/chats/generated-files/{claude_gen_file_id}`, look for the display name in `filename`. For the opaque identifier, a value such as 'claude_gen_file_abc123', read `id` instead. Each of these response fields is typed as a string.